`compliance_api_accessed` is the activity type that most calls to the Compliance API emit. Ingesting it alongside other types lets a security information and event management (SIEM) system record who queried compliance data, and when. Pass `activity_types[]=compliance_api_accessed` to scope an Activity Feed query to these events. In your client, take each activity whose `actor.type` is `api_actor` and read its `actor.api_key_id`, which attributes the access to a particular Compliance Access Key or Admin API key.